**`client.organization().workspaces().service_accounts()`: add and list**

In the Anthropic Rust SDK (`anthropic-sdk-rust`), `client.organization().workspaces().service_accounts()` manages the service accounts that belong to one workspace. Two of its methods use the collection path `/v1/organizations/workspaces/{workspace_id}/service_accounts`. The `add` method takes `ServiceAccountAddParams`, sends a `POST`, and returns a `ServiceAccountWorkspaceMember` when awaited. The `list` method takes `ServiceAccountListParams`, sends a `GET`, and returns `Page<ServiceAccountWorkspaceMember>`.

```rust
// add_params: ServiceAccountAddParams
client.organization().workspaces().service_accounts().add(add_params).await;

// list_params: ServiceAccountListParams
client.organization().workspaces().service_accounts().list(list_params).await;
```